Kofi writes the typed client library that his company's teams use to read customer records from the Claude API. He is deciding whether his parser should fail when the part describing Anthropic's approvals contains an entry he has never seen.

It should not fail. A user profile is the record of one end customer that a platform registers, and the `UserProfilePrograms` object gives that profile's standing in each program. A program is a set of capabilities or exemptions that Anthropic approves for the entity the profile represents. The Cyber Verification Program and Enterprise Frontier Safeguards are two such programs.

Anthropic may add programs, so new keys can appear in `UserProfilePrograms`. A key that the caller does not recognize should be ignored. Kofi's parser reads the programs it knows, skips any other key, and raises no error for it.